When several devices and browsers are logged in to one Claude account, the user needs a way to tell which entry is the one in front of them. Claude identifies it in the Active sessions list in Settings > Account by attaching a badge to the session in use at that moment. That marker is the "Current session" badge.